An unconditional-allow endpoint is the archival form of an Inference hooks integration, a feature available only to Claude Enterprise organizations. Anthropic sends the organization's AI security server, an HTTPS service, a signed `POST` for each governed request, and the frame in that request carries the conversation transcript. The archival server makes no policy decision. It answers every frame with the same body:

```json
{"action": "allow"}
```

Once that response has gone out, the server persists the frame it received. The stored frames form a real-time record of transcripts, and the server denies nothing.